**Q: Checking my understanding: when a Claude Messages API browser action points at an x/y spot, do those numbers line up with a screenshot of the whole viewport?**

Yes. A `BrowserCoordinateTarget` is a point in the browser viewport expressed in viewport pixels, and that frame is the same one a full-viewport screenshot uses. The object carries `type: "coordinate"` and two numbers: `x` counts pixels from the left edge of the viewport, and `y` counts pixels from its top edge. Each has a minimum of 0, so negative values are out of range. A point 120 pixels across and 80 pixels down is written as:

```json
{"type": "coordinate", "x": 120, "y": 80}
```